**Our Claude Managed Agents config has fast mode on. When I bump the model to Fable 5.2 or Mythos 5.2, does that come along?**

It shouldn't. Remove `speed: "fast"` in Claude Managed Agents, where it sits in the agent's `model` object. Remove it as well on any platform or hosting option where fast mode isn't listed as available for the model you're moving to, so check availability for each model and platform pair.

Messages API requests are a different case. Claude Mythos 5.2 supports fast mode there, as Claude Fable 5.2 does. On the Claude API the two cost the same in fast mode: $16 USD per million input tokens and $80 USD per million output tokens.